Mid-conversation tool changes, in beta for the Claude Messages API, address a specific prompt caching cost. The `tools` array comes first in the cached prefix, so editing it invalidates the cache for the whole conversation. With this feature a developer alters which tools the model can use between turns and the prefix remains intact. It runs on the models that support mid-conversation system messages, `claude-opus-5-6` among them, and requires a beta header such as `inline-tools-2026-09-15`.